**Is the version header mandatory for Update RBAC Group?**

I'm wiring up a rename call against the Claude API and wondering whether `anthropic-version` has to be there, and what value it would take.

**Answer:** On the Update RBAC Group endpoint, `POST /v1/organizations/rbac_groups/{rbac_group_id}`, `anthropic-version` is an optional header whose value is a string. Anthropic's curl example for this endpoint does include it, set to `2026-10-21`:

```bash
-H 'anthropic-version: 2026-10-21'
```

The endpoint belongs to the RBAC Groups API, which only Claude Enterprise organizations can use, and it can't modify groups that an identity provider provisioned (source type `"scim"`).